`Invalid access token, does not contain scopes:[whiteboard:read:admin,whiteboard:read]` is a runtime error that Zoom Whiteboard MCP (Model Context Protocol) can return. The Whiteboard MCP reference in the partner-built Zoom plugin for Claude lists it as one possible error shape when Server-to-Server (S2S) OAuth lacks the expected scopes, the permissions attached to the token. The bracketed part of the message names `whiteboard:read:admin` and `whiteboard:read`.